The night before a hands-on session, an engineer with a Mac laptop wants to have everything installed so that she does not lose the first hour to setup. For Anthropic's Deal Desk workshop, which builds an app on the Claude Managed Agents API, she needs an Anthropic API key with the Managed Agents beta enabled, the `ant` CLI, bun and `jq`. On macOS the `ant` command-line tool installs through Homebrew:

```bash
brew install anthropics/tap/ant
```

A teammate on Linux or another platform would follow the quickstart for `ant` instead. Bun comes from https://bun.sh and is what Deal Desk uses to install and run the app. When checking her key, she should confirm that the Managed Agents beta is enabled for it, since that is part of the requirement.